Someone at a board game rules assistant wrote a small input check for the team's Terraform variables: the workspace value must begin with `wrkspc_` and may never be empty. A new environment on Amazon Bedrock fails that check, and the team wonders whether the value or the check is wrong.

The check is too strict, because `workspace_id` in the Anthropic Terraform provider means different things per platform.

On Claude Platform on AWS (`platform = "aws"`) and on Claude Models on Google Cloud (Anthropic managed) (`platform = "google_cloud"`), the argument is mandatory. It carries a workspace ID like `wrkspc_01AbCdEf23GhIj`.

On Claude Managed Agents on Amazon Bedrock (`platform = "bedrock"`), it is optional and identifies an Amazon Bedrock project. Valid values are `default` or an ID beginning with `proj_`, such as `proj_01AbCdEf23GhIj`. When the line is missing, the provider uses `default`.